# Code review: narrating a 27-page deck with the Anthropic Python SDK

**Submitted change.** The script asks `claude-sonnet-5-5` (held in `MODEL_NAME`) to narrate Twilio's Q4 2023 earnings deck, as in the Claude Cookbook example. `prompt` holds the narration instructions and `base64_string` holds the encoded PDF.

```python
messages = [{"role": "user", "content": [
    {"type": "document",
     "source": {"type": "base64", "media_type": "application/pdf", "data": base64_string}},
    {"type": "text", "text": prompt},
]}]
response = client.messages.create(model=MODEL_NAME, max_tokens=8192, messages=messages)
```

**Message shape: approved.** The PDF was read in binary mode and base64-encoded, and the `document` block comes before the `text` block. With this input Claude works from the deck's text and its visual elements together.

**One request for the whole deck: approved.** The Cookbook's preferred way to get text from slides is a sequential narration from start to finish, which it describes as passing Claude the current slide along with the narration so far. Its sample code sends the full PDF with a single narration prompt and asks for the whole response in one message, which is what this change does.

**Output budget: change requested.** The 8192 figure comes from the Cookbook's helper for ordinary questions. Narrating all 27 pages runs well past 20K output tokens, so set `max_tokens=32000`.

**Call style: change requested.** For a request this long the Python SDK requires streaming. Replace the last line with:

```python
with client.messages.stream(model=MODEL_NAME, max_tokens=32000, messages=messages) as stream:
    narration_response = stream.get_final_message()

completion = "".join(block.text for block in narration_response.content if block.type == "text")
```

The first statement streams and retains the complete message, and the second joins only its text blocks. Please add a comment warning that this step may run for a few minutes.